`create-ai-agent` is a skill in MakeBox's AI Agents for GoHighLevel plugin for Claude. It creates a new AI agent in GoHighLevel, which can be a Conversation AI bot for SMS, web chat, WhatsApp, Instagram, Facebook or email, a Voice AI phone agent, or an Agent Studio agent. Whichever type is chosen, the new agent is always created switched off or in suggestion mode.